**How many multiagent types does Bedrock support?**

Exactly one multiagent type is available when you orchestrate agents with Claude Managed Agents on Amazon Bedrock, a beta that AWS operates and bills. The choice is narrower than what guides written for the Claude API describe: advisors can't be used, and neither can `multiagent_20261001`. For orchestration on Bedrock, the type to set is `coordinator`.